**Q: In a workbook built with Anthropic's datapack-builder skill, a loss would show up as -$123, correct?**

That form is ruled out. Rule 1 of the datapack-builder skill, in Anthropic's Investment Banking plugin, writes negatives in parentheses: $(123.0), not -$123. The rule covers financial data, meaning anything that measures money, such as revenue, sales, income, EBITDA, profit, loss, cost, expense, cash, debt, assets, liabilities, equity and capex. All of these take currency format with a $ sign, and the format depends on the units:

```
$#,##0.0   for millions
$#,##0     for thousands
```

Figures in millions therefore carry one decimal place, while figures in thousands carry none.